Tomás builds an internal dashboard for a logistics company that lists the access roles used in its Anthropic organization. He plans to key each row on the role's readable name, because names are easier to scan than IDs.

That key could break. In the Anthropic Terraform provider (public beta), the `anthropic_beta_rbac_role` data source reads one RBAC (role-based access control) Role, and its `display_name` attribute is the name of the RBAC Role. For a built-in role, meaning one that Anthropic provisions, `display_name` is Anthropic's name for the access that the role grants. Anthropic may change this name. To keep a lasting reference to a role, Tomás should store its `id`, and he can still show `display_name` as the label:

```hcl
data "anthropic_beta_rbac_role" "row" {
  rbac_role_id = var.role_id
}

output "role_key" {
  value = data.anthropic_beta_rbac_role.row.id
}

output "role_label" {
  value = data.anthropic_beta_rbac_role.row.display_name
}
```